**Briefing: Export for Shared Claude Docs**

On December 2, 2026, Anthropic announced a change to sharing in Claude Docs: people who receive a shared doc can now export most of those docs, whatever access level they hold. The change also reaches people outside the organization of the person doing the sharing. The claude.com changelog published the update under the headline "People you share Claude Docs with can now export them" and filed it under the product Claude and the feature Artifacts.

Access level here means the role a recipient has on a doc. Anthropic named four groups that can now save a copy: viewers, commenters, editors, and people invited from outside the organization. A viewer, for instance, can export a shared doc just as an editor can, so the ability to keep a copy does not depend on holding edit rights.

One qualifier matters. Anthropic's wording is that recipients can export *most* docs shared with them, not every doc. Anyone describing the feature to colleagues should keep that word in place rather than promise that any shared doc can be exported.

Claude Docs itself is offered on six plans: Free, Pro, Max, Ultra, Team, and Enterprise. Anthropic points readers to its Help Center for more details.